Ask Claude how to improve an assay, and the reply may read like a textbook overview; that was Marguerite's experience as a biochemist, and each new session meant starting the explanation over. The Claude Academy course AI Fluency for Scientists (beta) names the cause: without context about your work, AIs tend to give generic answers. The part of the course called "Give AI the context and goals it needs" shows what an AI has to know in order to be helpful and how to make that context persist between sessions. When Marguerite completes it, she has an AI that already knows her research, her methods and her goals, along with five experiments to try with it.